# The History and Management Chapters of an Initiation Report

Anthropic's anthropics/financial-services repository on GitHub includes an equity-research plugin, and its initiating-coverage skill ships a template for an equity research initiation report. The template reserves pages 8-19 for "Company 101," the descriptive account of the business. Within that range it allots 2-3 pages to Company History, 2 pages to Management & Ownership, 2-3 pages to Core Technology/Products, and 2-3 pages to Customers & Distribution.

Company History moves from origin to present in four steps. It opens with "The Early Days," a paragraph on who founded the company, when, why, and with what initial vision. A year-by-year timeline of key milestones follows, with entries for events such as funding, product launches, major partnerships and geographic expansion. A third part describes a major turning point or pivot, and it appears only if applicable. The chapter closes with the company today: its current position, recent developments and current strategy.

Management & Ownership begins with people. Each key executive receives a bio paragraph under name and title, and the bio covers four things: current role and responsibilities, prior experience and track record, key accomplishments at the company, and education or credentials.

The chapter then turns to structure. Corporate Structure & Governance states the entity type (the template's examples are C-Corp and PBC), the composition of the board and any special governance features, and it adds a governance diagram if applicable. Ownership Structure carries a condition, "if disclosed." When the information is available, it lists major shareholders with their ownership percentages, strategic investors, employee ownership and insider ownership trends.